Fast mode on Claude Models on Google Cloud (Anthropic managed) has a different model list for each API. Messages API requests get it with Claude Opus 5.5, Claude Fable 5.2 and Claude Mythos 5.2. Managed Agents gets it with Claude Opus 5.5 alone. For Claude Opus 5.5, a plain Messages request needs one added field and no `fast-mode-2026-02-01` beta flag:

```json
{ "speed": "fast" }
```